Initiating-coverage, a skill in Anthropic's GitHub repository anthropics/financial-services, describes its output as comprehensive first-time coverage reports "following institutional standards (JPMorgan, Goldman Sachs, Morgan Stanley format)." The skill also fixes a typographic default: Times New Roman is used throughout all documents. That font is a default rather than a requirement, so a user who specifies a different one overrides it.